Version floors of 28 for Docker, 1.6 for `jq`, and 2.0 for the `ant` CLI must be met before self-hosted, policy-governed Claude Managed Agents sessions can be tried this way. Homebrew supplies the CLI through `brew install anthropics/tap/ant`. Credentials come from one of two routes: `ANTHROPIC_API_KEY` exported in the shell, or a single `ant auth login`. With NVIDIA OpenShell also installed, a machine has everything required by the OpenShell demo in anthropics/claude-quickstarts.